**Q: Is there a special rate or free allowance for using Claude on Apple platforms through the Swift package?**

Standard API pricing applies. When an app uses Claude for Foundation Models, the beta Swift package that adds Claude to Apple's Foundation Models framework, its requests go to the Claude API and the usage is charged to your Anthropic account. That leads to one prerequisite: your organization must have either an available credit balance or an active billing method. One of the two is sufficient. Confirm this before running your first session, since using Claude through the package depends on it just as it depends on the OS 27 betas and Xcode 27.